**Q: What's in the sample checklist for Claude Code Action's checklist review, and which tools does Claude get?**

The "Custom PR Review Checklist" workflow in the solutions guide of `anthropics/claude-code-action` groups its sample checklist under four headings: Code Quality, Testing, Documentation and Security. Sample items include "No commented-out code", "Test coverage > 80%", "CHANGELOG.md updated" and "No hardcoded credentials". The checklist is meant to hold team-specific criteria, so those items are examples. For tools, the workflow allows the inline comment tool and the `gh pr comment` command through `claude_args`:

```yaml
claude_args: |
  --allowedTools "mcp__github_inline_comment__create_inline_comment,Bash(gh pr comment:*)"
```